A `409` with `memory_path_conflict_error` from Claude Managed Agents (beta) means that a new memory (a text document in a memory store) was aimed at a `path` already in use. The create request doesn't overwrite the existing document, and the `conflicting_memory_id` field reports which memory is there. This response comes from CreateMemory, which is `POST /v1/memory_stores/{memory_store_id}/memories` over HTTP and `memories.create` in the SDK.